A pair of engineers building a hiking-trail condition bot on Cloud Run want a reference to hold their decoded token against. They can fetch a Google-signed token, but neither knows which fields should appear before it is traded for Claude API access.

Under Workload Identity Federation (WIF), that token is exchanged for a short-lived Claude API access token. Requested with `format=full`, its payload looks like this:

```json
{
  "iss": "https://accounts.google.com",
  "aud": "https://api.anthropic.com",
  "sub": "104892...",
  "azp": "104892...",
  "email": "inference-worker@my-project.iam.gserviceaccount.com",
  "email_verified": true,
  "exp": 1775527120
}
```

Seven claims are present: `iss`, `aud`, `sub`, `azp`, `email`, `email_verified`, and `exp`. The issuer `iss` is Google's, and `aud` is the audience that was requested. The engineers will use `sub`, the service account's numeric unique ID, and `email`, its readable address, in their Anthropic federation rule.